Tuning a Claude-powered app on the same cases used to score it produces a misleading result, and eval hill-climbing guards against that. The analyzer that proposes each change sees transcripts from the train cases and none from the test cases. Test transcripts are still written to disk, since the loop saves a complete transcript for each repeat run of all cases. Each one is a file at `traces/<id>_rep<k>.json` inside the variant's directory.